Priya, a freelance bookkeeper who writes some TypeScript, has built an email assistant that pulls expenses out of receipts. The code that totals the amounts also builds the table shown in chat, so every layout tweak risks breaking the sums.

The email-agent demo in the anthropics/claude-agent-sdk-demos repository includes a design document for this kind of tangle, the UI State and Components Specification. It defines a system for managing persistent UI state and rendering custom components in the email agent, and it keeps state management (the data) apart from rendering (the presentation). Actions and listeners update the state. Components visualize it.

Following that design, Priya would have an action or listener record each expense in the state and let a separate component draw the table. Restyling the table then touches only the component, and her totals logic stays where it is.